**Reasoning that persists across turns in "Build an agent that thinks across tool calls"**

The Claude Platform example "Build an agent that thinks across tool calls" shows that an agent's reasoning can last beyond a single turn. Its subject, a small inventory agent, keeps its reasoning from one turn to the next. The same agent reasons between its tool calls, so the example covers thinking both within a run of tool use and over the course of a conversation.